**One of our iOS devices doesn't seem to be getting Anthropic API credentials through Apple App Attest. Can the Claude Compliance API show me whether the exchange was refused and why?**

Yes, through the `status` object. Call `GET /v1/compliance/activities` and find the `platform_app_attest_authentication` activity, which records an attested mobile device's attempt to exchange an App Attest assertion for Anthropic API credentials:

```
GET /v1/compliance/activities?activity_types[]=platform_app_attest_authentication
```

`status` gives the result of that token exchange. Inside it, `outcome` is a string that says whether the exchange succeeded or was denied. `reason` is a short reason code, supplied when the exchange did not succeed. `status` is optional and can be null, and the same is true of `reason`, so check that each has a value before you read it.